Halfway through updating product listings, Claude stopped working hands-off and began asking shop manager Yusuf to confirm every single step. He hadn't touched any setting and assumed something had broken.

Yusuf was running Claude in Chrome, on a paid plan, in "Automatically approve" mode. In that mode Claude reviews each action for safety and automatically blocks anything it determines to be unsafe. When an action is blocked, Claude either looks for a safer way to finish the task or pauses and asks the user directly. If it keeps running into blocks, it switches back to asking permission for each step, which is what Yusuf saw.

He can carry on by reviewing each request and allowing or denying it. Moving to "Skip all approvals" would remove the automatic safety check, and that mode is only for tasks where he completely trusts everything involved.